# Worked example: a carrier deploys a Claude apps gateway in its own public block

A carrier numbers its internal network from a public IPv4 block that it owns, so its Claude apps gateway (the self-hosted SSO service for Claude Code) has no private address. The administrator declares the block with `gatewayInternalNetworks`, which lets `/login` accept a gateway in that block from a machine in the same block.

**Step 1: confirm versions.** Every developer machine needs Claude Code v2.1.268 or later. An earlier version ignores the key and applies the private-address rule.

**Step 2: extend the managed settings.** The key sits beside the login keys, whether those come from the managed settings file, an MDM profile or a registry policy. In user, project or server-managed settings it is ignored.

```json
{
  "forceLoginMethod": "gateway",
  "forceLoginGatewayUrl": "https://claude-gateway.internal.example.com",
  "parentSettingsBehavior": "merge",
  "gatewayInternalNetworks": ["203.0.113.0/24"]
}
```

`203.0.113.0/24` is a placeholder. Claude Code refuses documentation ranges, so the carrier substitutes its real block. The `parentSettingsBehavior: "merge"` line is there so that Claude Desktop can hand the gateway's egress allowlist to the Claude Code sessions it launches.

**Step 3: close the perimeter.** Declaring a block is no license to put the gateway on the internet, since settings pushed by a trusted gateway can run commands on developer machines. Firewall or load balancer rules keep outside traffic away.

**Step 4: mirror the block on the gateway.** The administrator sets `access_control.allow_cidrs` to the same block. A load balancer or ingress that belongs in `listen.trusted_proxies` gets listed there as well. Without that entry, `allow_cidrs` is compared with the frontend's address instead of the developer's.